**Decision guide: scopes for Zoom Contact Center flows and asset cleanup**

Use these questions to choose granular OAuth scopes for an app that manages flows and assets in Zoom Contact Center. The answers come from `granular-scopes.md`, a reference in the Zoom plugin in Anthropic's knowledge-work-plugins repository.

**Does the app only look at a flow or export it?** Choose `contact_center:read:flow:admin`. It applies to getting a flow, exporting a flow, listing a flow's entry points and listing entry points.

**Does it need a list of flows?** Add `contact_center:read:list_flows:admin`. The "List flows" endpoint has this scope to itself.

**Does it bring something new in?** Importing a flow and adding flow entry points both use `contact_center:write:flow:admin`.

**Does it change or release an existing flow?** Editing and publishing share `contact_center:update:flow:admin`.

**Does it take something away from flows?** Deleting a flow and removing flow entry points share `contact_center:delete:flow:admin`.

An app that exports a flow, imports a flow and then publishes it therefore touches three scopes:

```
contact_center:read:flow:admin
contact_center:write:flow:admin
contact_center:update:flow:admin
```

**Does it delete from the Asset Library?** The choice depends on what is being deleted. A whole asset or an asset category needs `contact_center:delete:asset_library:admin`. The endpoint named "Delete asset items" needs `contact_center:write:asset_library:admin` instead, so in this group a deletion does not always map to the delete action.